**Q: Where is the chat UI code in the copilot-kit-ag-ui quickstart? How does the managed agent end up in the chat window?**

A: The quickstart (in anthropics/claude-quickstarts) has no custom chat code. `ManagedAgentsAgent`, the class that the `@ag-ui/claude-managed-agents` adapter provides for a Claude Managed Agent, is a plain AG-UI `AbstractAgent`. The server registers it in a self-hosted `CopilotSseRuntime`, and the frontend renders it with CopilotKit's stock `CopilotChat` component inside `CopilotKitProvider`.

On the server side, `server/src/index.ts` holds the whole integration on Express. That file also takes its CORS settings from `ALLOWED_ORIGINS` and serves `web/dist` as static files when the frontend has been built.